**Finding, toggling, and favoriting plugins in Claude Code**

If a plugin you turned off seems to be missing from the **Installed** tab of `/plugin` in Claude Code, look at the end of the list: disabled plugins that aren't favorites sit there under a collapsed header. To make the selected plugin a favorite, press **f**. Narrowing the list takes no special key, because whatever you type is matched against names and descriptions. Turning the selected plugin on or off is done with **Space**, and viewing its details with **Enter**.